An on-call engineer, Sam, built a monitor that turns green whenever a customer key's `error` field is empty. A teammate questions whether green really means healthy.

It doesn't. In the Claude API's Google-managed data controls (beta, `anthropic-beta: google-managed-data-controls-2026-09-01`) for Claude on Google Cloud's Agent Platform, an `active` region status under `cmek`, the customer-managed encryption key control, has three informative fields:

- `error` says why Google Cloud KMS refused the region's latest use of the key. A `null` means there is no refusal to report, and it does not mean that the key works.
- `last_checked_at` is when the region last got a successful answer from KMS for the key, or `null` when it has none to report.
- `validated_at` is when the status last became `active`.

Both timestamps use RFC 3339 format. Sam adds `last_checked_at` to the monitor beside `error`.